**With the "plain language" skill gone from the claude-for-legal legal-clinic plugin, did the readability rules go with it? I assumed only `/client-letter` kept them.**

The rules carried over to both replacements, not just one. When `plain-language-letters` was deprecated and split during the v2 rebuild of Claude for Law School Clinics, its work went to `/client-letter`, for routine correspondence, and to `/status client`, for substantive client status updates. Each of them applies the plain-language standards set out in CLAUDE.md, which cover reading level and the avoidance of jargon. A short document request drafted with `/client-letter` and a substantive update drafted with `/status client` are therefore held to the same CLAUDE.md standards.